**Worked example: two Claude Security scans and what "verified" covers**

In the Claude Security plugin for Claude Code, researcher agents hunt for flaws, a panel verifies each candidate, and the Security Lead agent writes CLAUDE-SECURITY-RESULTS.md. Alongside it, `render_report.py` generates the JSONL, the SARIF and the stamp from `findings.json` and `votes.json`, and none of them is written by hand. The two runs below are hypothetical.

*Run one: researchers went missing.* Suppose coverage.researchersDispatched is 14, coverage.researchersReturned is 12, and the stamp's verification.status is "verified". The plugin's report spec then requires the Coverage section to say that two researchers did not return and that their reading is missing from the scan. Each entry of coverage.lostResearchers is named by its reading with its recorded reason quoted, and no other explanation is offered. Had there been more than 10 entries, they would be grouped by reason instead. Any statement about what the research covered may credit only readings in coverage.returnedReadings.

The closing "What was verified" paragraph describes the pipeline, the votes each finding survived and the status. Here it must add that "verified" does not cover the missing readings. With any status other than "verified", it would have to explain the status in plain language and say what to do about it.

*Run two: a small scope.* Suppose a scoped scan at medium effort covers few files and coverage.collapsed is "small-scope". The scan ran with a single researcher rather than the full component matrix. The report says so, gives coverage.scopeFiles, and describes the run as a fast targeted pass that is still panel-verified but is not an exhaustive read.